# Troubleshooting: a skill from an MCP server will not load

This entry covers the MCP Skills extension (`io.modelcontextprotocol/skills`), through which a host application discovers and reads Agent Skills from a server. A skill entry describes one skill, and its manifest lists the skill's files. Start by finding out whether the server returned an error or the host rejected the content.

**The server returns `-32602`.** This JSON-RPC code means Invalid params. The server uses it for an unknown skill, an unknown file, or an invalid directory URI. Check the URI that was sent.

**The server returns `-32603`.** This code is Internal error, and it reports a failure inside the server.

**The skill is missing from `skills/list`.** A listing may be empty or partial, so absence does not prove that the skill is gone. Servers must support direct lookup independently of listing, so request the skill by URI. The request below uses protocol revision `2026-07-28` or later and omits `_meta` for brevity.

```json
{
  "jsonrpc": "2.0",
  "id": 2,
  "method": "skills/get",
  "params": {
    "uri": "skill://code-review/SKILL.md"
  }
}
```

**The manifest seems to continue on the next page of results.** That is a server defect. Every skill entry is atomic, and a server must not split a manifest across pages.

**`resources/read` succeeded, but the host refused the file.** A mismatch in digest, size, frontmatter, or manifest is a host-side condition, so no JSON-RPC error code accompanies it. The host rejects the content and refreshes the entry. Loading the file anyway is prohibited, because content that fails verification must not be used. The same `skills/get` request replaces stale metadata.